**MCP Bundle (MCPB, `.mcpb`)**

An MCP Bundle, shortened to MCPB and saved with the `.mcpb` file extension, is a zip archive with two things inside: a local MCP (Model Context Protocol) server and a `manifest.json` file. Claude Desktop treats the archive as a desktop extension and installs it in a single click, the way a browser installs an extension. The manifest is required metadata that describes what the bundle does, how to run it, which tools it provides, and what configuration it needs.